The landing view in the Claude for Government portal depends on a person's role. Organization owners land on the organization admin view, while members who hold no administrative role land on their account view. Tenant administrators, who manage the agency's overall deployment, get to the tenant view by using the **Switch to tenant view** link, located in the footer of the organization admin view.